A developer who has spent years on web apps joins a team that ships a Mac client for a music school. His first ticket is to add Zoom lessons to it, and he is unsure which questions to ask before writing code.

The Zoom plugin for Claude, in Anthropic's knowledge-work-plugins repository, names three common question patterns in its pointer file for the Zoom Meeting SDK (software development kit) on macOS. One concerns the interface: "How do I choose default UI vs custom UI?" Another concerns entering a meeting: "How do I handle start/join flows with host privileges?" The third concerns setup order: "Which service/controller delegates must be registered first?"

These three give him a starting list for the ticket. The same file, `skills/meeting-sdk/references/macos.md`, directs macOS Meeting SDK questions like these to `../macos/SKILL.md` as the place to start.